Mei calls Claude Code from a shell script dozens of times a day for small edits. Each call feels slow to start, and none of them needs her project instructions or integrations.

Bare mode, turned on with `--bare`, is a minimal mode that makes scripted calls start faster:

```bash
claude --bare -p "query"
```

It skips auto-discovery of her hooks and of skills, custom commands, subagents, MCP servers, auto memory and CLAUDE.md. One exception remains: skills in a directory she passes with `--add-dir` still load. In bare mode Claude has access to Bash, file read and file edit tools, which covers Mei's edits. The flag also sets `CLAUDE_CODE_SIMPLE`. If a task depends on CLAUDE.md instructions or an auto-discovered MCP server, she should leave `--bare` off.